A search on a public library's lookup server for an AI agent can return thousands of records in one reply. The library's systems administrator wants results to stay a manageable size without hiding from the agent that some were left out.

The Node/TypeScript guide in Anthropic's mcp-builder skill (anthropics/skills repository), written for MCP (Model Context Protocol) servers that already use v1 of the TypeScript SDK, puts three relevant items on its code quality checklist. Pagination, returning results in pages, should be properly implemented where applicable. Large responses should check a `CHARACTER_LIMIT` constant and truncate with clear messages. Filtering options should be provided for potentially large result sets. The checklist separately asks that response formats "optimize for agent context efficiency", and the guide says pagination, filtering, field selection and formatting should be shared across tools rather than copied into each.